Which invite the Claude API returns from its beta Get Invite endpoint is decided by the last segment of the request URL. That segment carries the Invite's ID as a string, and the parameter is named `invite_id`. No other path parameter exists on the route, which reads `/v1/organizations/invites/{invite_id}` and is called with the GET method.